Two days are budgeted in the sprint of a construction-scheduling assistant on the Claude API for "new record format". The team already parses records of Anthropic staff viewing content and expects records of preserved content to need fresh code.

They don't. In Access Transparency, a `cmek_preserve` activity (content preserved beyond standard retention) carries the same fields as an `anthropic_access` activity (a human view). Only `type` differs, so the existing Compliance API Activity Feed parser handles both:

```json
{
  "id": "activity_01AbCdEfGhJkMnPqRsTuVwXy",
  "type": "cmek_preserve",
  "created_at": "2026-07-02T09:41:53.204118Z",
  "accessed_at": "2026-07-02T09:41:50.118764Z",
  "organization_id": "org_0123456789abcdefghijklmn",
  "actor": { "type": "anthropic_actor", "email_address": null },
  "resource_details": { "type": "message", "id": "msg_0ExampleExampleExample" },
  "accessor_department": "Safeguards",
  "reason_code": "policy_violation_investigation",
  "organization_uuid": "00000000-1111-2222-3333-444444444444",
  "transparency_log_leaf_index": 57
}
```

The team only widens its `type` check. `transparency_log_leaf_index`, the event's position in the organization's transparency log (beta), is absent when the event has no leaf.